**We manage Claude Desktop on 3P through the Enterprise Admin Console. I assume I push `builtinBrowserSignInCodesEnabled` like everyone else to let Claude find login codes?**

Leave that key unset. For Claude Desktop on third-party (3P) managed from the Enterprise Admin Console, the steps happen in the console: first turn on the built-in browser, then turn on the **One-time sign-in codes** switch in that same section. The feature, available in version 20.10192.0 or later, lets Claude search a user's connected apps such as email for a one-time code and offer it on the secure sign-in form. Each code that Claude finds counts as conversation content, which means your inference provider receives it and the device keeps it in the conversation's history.